The memo instruction was the longest of three final-answer formats in Anthropic's 20-issue triage measurement on Claude Sonnet 5. It requested six headed sections: problem summary, evidence, duplicate check, recommended label, next steps and confidence. It also said "Be thorough and explicit." Run on August 19, 2026 with prompt caching on and `max_tokens` at 3,000, a cap no response reached, it produced six times the output tokens of the two-line LABEL/SUMMARY answer. Its cost was 2.8 times that of the one-line `DECISION | LABEL | REASON` answer.